**Where follow-up text goes in an async tool conversation**

Tool results come first and the user's text comes after them: that is the order for a `user` message carrying both, when you extend the sample Python loop for async tools on the Claude Messages API. Out of the box, the loop takes only one message from the user, at the beginning. Its function for adding results rebuilds the last message and expects only results there. Keep typed text in separate storage, away from the results, and give the job of building every `user` message to that function, `add_results`.